**Q: Off-by-one row references have burned me in cash flow builds before. Does the dcf-model skill tell Claude to guard against that?**

It does. For the free cash flow build in a discounted cash flow (DCF) model, the dcf-model skill in Anthropic's financial-services repository flags as critical that row references must point to the correct assumption rows. Its example layout puts the D&A % assumption at `$E$21`, CapEx % at `$E$22` and net working capital % at `$E$23`, and Claude is told to confirm that such row numbers match the actual layout before writing formulas. Claude is also told to test formulas immediately after creating them, and to test one column first and only then copy it across.